Section 9.4.3 of the FDA clinical protocol template, an asset of the clinical-trial-protocol skill in Anthropic's anthropics/healthcare repository, covers how secondary endpoint results will be presented. It gives as examples adjusted means (least-squares means, LSMEANS) with standard errors, odds ratios with 95% confidence intervals, prevalence rates and number-needed-to-treat. It further asks for details on checking the assumptions that certain analyses require, such as proportional hazards, transformations or, when appropriate, nonparametric tests. The analysis populations, as discussed in Section 9.3, Populations for Analyses, must also be described.